Being idle does not always mean that a Claude Managed Agents (beta) session will take new input. When a `user.message` comes back with a 400, look at why the session went idle. Unanswered tool calls have to be answered before the message can go through, although sessions using async tools usually accept it regardless; this is the `requires_action` case. An exhausted budget has to be lifted to a higher amount or removed; this is the `budget_reached` case.